**The TTL ordering rule**

In Claude API prompt caching, TTL is the lifetime of a cache entry, either 5 minutes or 1 hour. Assigning one TTL to one block and the other TTL to another block requires explicit `cache_control` markers. Order is constrained: longer-lived entries must precede shorter-lived ones, so a 1-hour entry has to appear ahead of any 5-minute entry.

```json
"system": [
  {"type": "text", "text": "<style guide>", "cache_control": {"type": "ephemeral", "ttl": "1h"}},
  {"type": "text", "text": "<session notes>", "cache_control": {"type": "ephemeral"}}
]
```